A more balanced analysis of an architecture decision comes from spelling out the alternatives, and this holds even for someone who already favors one choice. That is the reasoning behind the tip "Name your options" in `/architecture`, the skill for Architecture Decision Records (ADRs) and system design evaluation that Anthropic includes in the Engineering plugin of its anthropics/knowledge-work-plugins GitHub repository.